# Pre-Launch Checklist for a Python Service Calling Claude Fable 5.1

**The model ID is chosen by platform.** Keep the mapping in one place, such as a plain Python dictionary with labels of your own:

```python
FABLE_5_1_IDS = {
    "claude_api": "claude-fable-5-1",
    "claude_platform_on_aws": "claude-fable-5-1",
    "microsoft_foundry": "claude-fable-5-1",
    "google_cloud_google_managed": "claude-fable-5-1",
    "google_cloud_anthropic_managed": "claude-fable-5-1",
    "amazon_bedrock": "anthropic.claude-fable-5-1",
    "amazon_bedrock_runtime": "global.anthropic.claude-fable-5-1",
}
```

Five platforms share the bare ID, including both forms of Claude Models on Google Cloud. Amazon Bedrock adds `anthropic.`, and Amazon Bedrock (bedrock-runtime) adds `global.anthropic.`.

**No setting depends on `budget_tokens`.** That parameter belongs to extended thinking, the manual mode on earlier models. Claude Fable 5.1 uses adaptive thinking alone. It is always on, the model decides how much to think, and `effort` is the control for depth.

**The effort level is a deliberate choice.** On the Claude API, Claude Fable 5.1 defaults to `high`, as does Claude Fable 5.2. Claude Opus 5.6, Claude Sonnet 5.6 and Claude Haiku 5.5 default to `medium`. If staging runs one of those three and production runs Fable 5.1, unset values will not match.

**Changes of effort inside a conversation use per-message effort.** This feature adjusts the level partway through without invalidating the prompt cache, which suits a session that mixes quick lookups with hard problems.

**Input size estimates use the current tokenizer.** The context window is 1M tokens. With the tokenizer introduced in Claude Opus 4.7, that holds about 555k words, or about 2.5M Unicode characters. A limit copied from models before that tokenizer, which fit about 750k words in 1M tokens, would let oversized documents through.